Two Claude models power a birdwatching app: one identifies species from written field notes, and the other composes weekly sighting summaries. Both reuse a long regional guide across calls. In the cost script, the developer hard-coded one discount constant for all reused tokens and applied it to both models.

That constant is the flaw. Tokens served from the Claude API prompt cache are called cache reads, and they are billed at a fraction of the base input rate. The fraction differs by model, so no single cache-read figure holds for all models. The script needs one value per model, taken from the pricing page at the time the rates are fetched rather than recalled. Cache reads then sit as one of four separately priced counts in each task's total, alongside regular input, cache writes and output.